Setting `enabled` to true in `configs` works for members, meaning browser operations, that your driver class implements. In the beta browser toolset of the Anthropic Python and TypeScript SDKs, enabling a member the class doesn't implement is a configuration error. One exception exists: a class that overrides `execute` can enable such a member without that error.